**Where does the twelfth key go?**

Appending `user_profile_id` after the 11 required keys produces the wrong bytes for a version `0x02` entry in the Access Transparency transparency log (beta, Claude Compliance API). The key belongs in sorted order, after `type` and before `workspace_id`, which brings the count to 12. Pretty-printing also breaks the entry, since insignificant whitespace is not allowed, and so does escaping characters beyond the minimum. A numeric value anywhere signals an error, because a leaf has no numbers. Together these constraints are what the log means by canonical JSON.